What must be in place before the first end customer gets a user profile on AWS, outside Amazon Bedrock? Three things are needed: the platform's own base URL, the platform's own authentication, and a calling principal that holds the user profile IAM actions. No account has to be linked beforehand, provided the profiles are created in your own organization on that same platform. This setup describes Claude Platform on AWS. The resulting profile IDs are the values that tie each request to a specific end customer.